**Q: We depend on a Stable MCP extension in production. When can its behavior change, and can I see what's coming ahead of time?**

Changes arrive at known points, and you can preview them. According to SEP-3392 (Extension Lifecycle, created 2026-09-25), a change to a Stable Model Context Protocol extension takes effect only together with a core protocol revision. Before then, the pending change is visible in the extension's `draft/` directory, so that is the place to watch. Because every request declares its protocol revision, tying extension revisions to core revisions lets a change take effect without breaking peers that remain on an earlier revision. This timing applies to the Stable stage only; Experimental and Beta extensions may make breaking changes with Extension Maintainer approval.